Sigma is a plugin in the Claude marketplace, made by Sigma Computing. Its listing carries the label "Anthropic verified". The listing describes what the plugin does in one sentence: "Build finished Sigma dashboards and data apps from a conversation, connected to your Sigma organization." By that description, the starting point is a conversation, the results are completed dashboards and data apps in Sigma, and the work is linked to the user's own Sigma organization.